**Q: I think a ZAK token is the only way to authorize a Zoom Meeting SDK app that joins meetings outside its account. Correct?**

No, it is one of three. The Meeting SDK Linux reference in the partner-built Zoom plugin (anthropics/knowledge-work-plugins) says such apps must be authorized beginning March 2, 2026, and it lists these options: the App Privilege Token (OBF), the ZAK Token (Zoom Access Key), and the On Behalf Token, which it describes as being for specific use cases. The `JoinParam4WithoutLogin` structure in that reference has fields with matching names (excerpt):

```cpp
const zchar_t* userZAK;             // Zoom Access Key
const zchar_t* app_privilege_token; // App privilege token (for raw data)
const zchar_t* onBehalfToken;       // On behalf token
```